Which Claude model answers a request is set separately from the shape of its answer. In the Ruby call below, `output_config` turns on structured outputs (a reply that matches the schema class `River`), while `model:` selects Claude Opus 5.6:

```ruby
class River < Anthropic::BaseModel
  required :name, String
end

message = client.messages.create(
  model: Anthropic::Model::CLAUDE_OPUS_5_6,
  max_tokens: 1024,
  messages: [{ role: "user", content: "name a long river" }],
  output_config: { format: River }
)
```

The Claude Ruby SDK lets that selection be written as a constant, here `Anthropic::Model::CLAUDE_OPUS_5_6`.